A startup's designer sends a contract manufacturer a 3D file of a housing with no print attached. The applications engineer who receives it asks how far the automated reading of that file can be relied on.

In the claude-for-manufacturing plugin's geometry estimate, this is geometry path `C1`: a STEP or other 3D file, and no drawing. The file is imported and read, and nothing is generated. The `origin` field is `customer_step` or `hand_entered`.

The contract attaches a warning. STEP import through the connector is unverified, and so is reading the STEP as text without CAD. The engineer cannot treat either route as proven.

The classification changes if the designer's package also includes a drawing. A C1 line with a drawing is C2, the path on which the model is generated from the drawing's dimensions, tolerances and notes.